**Q: Australia's the one with data localization rules, according to Anthropic's compliance-check skill?**

No, the skill attaches data localization to China. In its table of regulations to monitor, the compliance-check skill in Anthropic's legal plugin says that China's PIPL has strict cross-border transfer rules, data localization requirements and CAC oversight. Australia's entry is the Privacy Act, and the two features that the skill singles out for it are the Australian Privacy Principles (APPs) and a notifiable data breaches scheme.

The table gives only each law's key differentiators. The skill states that it does not provide legal advice, that qualified legal professionals should review compliance assessments, and that current requirements should be verified with authoritative sources because they change frequently.